An "optional" label in the Claude Console can mislead you while you enable the Enterprise Frontier Safeguards beta for a Claude Platform on AWS workspace. One storage setting may carry that label although EFS requires a bucket in it, and skipping it risks a failed save or Anthropic Human Review remaining on. The setting is **Safety Case and Transcript storage**. Should the Console reject your bucket, talk to your Anthropic account team before trying another. Should the setting be missing from the page, talk to them before you save.